When a recent Claude Opus model skips a tool that it should have called, the tool's definition in the Claude API request is a place to look. Recent Opus models are more conservative about reaching for tools, and their should-call rate improves measurably once the definition states when the tool applies. These statements are called trigger conditions, and they go in the tool's `description` field. One example reads "Call this when the user asks about current prices or recent events".